**Decision guide: does the ETL Integrator plugin match the job?**

A developer looking through the Claude plugin marketplace can check ETL Integrator against a task by asking four questions.

*What needs to be generated?* According to its marketplace listing, ETL Integrator generates webhook handlers, connectors for REST and GraphQL, and ETL scripts. A job that moves data by extracting it, transforming it and loading it elsewhere corresponds to the ETL scripts. Code that must communicate with a web API built in the REST or GraphQL style corresponds to the connectors. Code that must receive webhooks, the requests another system sends when an event happens, corresponds to the handlers.

*Where will the work be done?* ETL Integrator is a Claude Code plugin, and its listing describes the generation as happening "from Claude Code".

*Which tool does the plugin operate?* The answer is etlgen, a command-line client, meaning a program run by text commands. The listing says that the plugin drives etlgen, which is how a developer in Claude Code gets scripts, connectors and handlers generated with Fibtec's ETL Integrator.

*Who made it, and how is it labelled?* The listing reads "Made by Fibtec Limited", so the plugin comes from Fibtec Limited. The marketplace also marks ETL Integrator as "Anthropic verified".

A Claude Code user who needs a GraphQL connector, for example, is asking for one of the outputs that the listing names for this Fibtec Limited plugin.